**Q: I use 1Password for my SSH keys, and my identity file points at a public key. Code sessions over SSH in Claude Desktop kept failing to connect. Do I have to rework my setup?**

Not for that reason, if you update. Claude Desktop v1.37937.0 (2026-08-25) fixed SSH connections in Code that failed when the configured identity file was a public key, an arrangement that is common with 1Password. If you're on an earlier version, moving to v1.37937.0 or later brings in the fix.

That release also improved what happens after a dropped connection. When an SSH session reconnects and the host needs a password or a one-time code, the app can ask you for it during the reconnect.